Retired Opus, Sonnet and Haiku models on the Claude API follow one rule: each family has a single suggested successor. Opus 4 and Opus 4.1 go to `claude-opus-5-6`. Sonnet 3.5, Sonnet 3.7 and Sonnet 4 go to `claude-sonnet-5-6`. Haiku 3 and Haiku 3.5 go to `claude-haiku-5-5`. Amazon Bedrock and Claude Models on Google Cloud (Google managed) set their own retirement schedules.